**Handing a Discord bot token to Claude Code**

Rafael, a backend engineer at a logistics startup, copied his bot's token from the Discord Developer Portal and installed the Discord plugin in Claude Code. He usually keeps such values in shell variables and wonders whether that works here.

It does. The plugin is a Claude Code channel, an MCP server that pushes events into a running session, currently in research preview. It accepts the token in two ways. The first is the configure command, run in Claude Code:

```
/discord:configure <token>
```

That command saves the token to `~/.claude/channels/discord/.env`. The second way matches Rafael's habit: he sets `DISCORD_BOT_TOKEN` in his shell environment before launching Claude Code.

Either way, he still has to restart with `claude --channels plugin:discord@claude-plugins-official` before messages to the bot reach his session.